**App Store subscriptions to Claude and promotions**

An App Store subscription to Claude, whether on iOS or Android, comes with a limit: its subscribers are unable to take advantage of promotions at this time. The restriction covers both mobile platforms. It is in addition to the general eligibility rule for Claude coupons and promotions, under which these offers are generally only available to users who are trying out a paid plan for the first time.